Additional Include Directories, found under C/C++ → General in Visual Studio, gets five entries in the project template of the Zoom plugin's Meeting SDK Windows reference. The template begins with a new C++ Console Application. Three entries point to the SDK's `h` folder and its `meeting_service_components` and `rawdata` subfolders, and two point to the vcpkg include folders for jsoncpp and curl.

```
$(SolutionDir)SDK\$(PlatformTarget)\h
$(SolutionDir)SDK\$(PlatformTarget)\h\meeting_service_components
$(SolutionDir)SDK\$(PlatformTarget)\h\rawdata
C:\vcpkg\packages\jsoncpp_$(PlatformTarget)-windows\include
C:\vcpkg\packages\curl_$(PlatformTarget)-windows\include
```